SEP-2567 (created 2026-03-11) treats a state handle on an unauthenticated Model Context Protocol (MCP) server as a capability token, because there is no auth context to check. A state handle is the server-minted ID that carries state across tool calls. It should be generated with at least 128 bits of cryptographically secure entropy, never derived from predictable inputs, and given a bounded lifetime. Exposure grants access for that whole lifetime, so servers should size it accordingly.